The **Configure** link sits in the footer that ends every Claude Tag reply in a Slack channel. Selecting it opens a claude.ai page for that specific channel, known as the Configure page. Replies in direct messages (DMs) don't carry the link. A command sent in the channel reaches the same page:

```
@Claude !configure
```

Claude responds to that message with a link to the channel's Configure page.